Six months into using AI for his accounting coursework, Rafael has good grades but a nagging doubt about whether he could reconcile a ledger alone. He set his habits early in the term and has never revisited them.

Claude Academy's AI Fluency for Students course stresses in Lesson 5 that continuous reflection on AI practice is crucial. Regular reflection, the course says, ensures continued growth and keeps AI use aligned with one's values. It suggests questions like these:

- Is this helping me grow?
- Am I developing needed skills?
- Am I being honest about AI's role?

Rafael can ask himself all three after finishing a problem set and repeat the check regularly. If his honest answer to the second question is no, that tells him his habits around reconciliation exercises need to change.